A freelance marketer named Tunde has taken on a client whose Wix shop needs work in several places at once: the phone experience, the checkout, the coupons and the mailing list. Before he adds a tool to Claude, he wants to know whether one plugin reaches all of those areas.

The marketplace listing for WiX Stores Sales & CRO - Automations.app answers this directly. According to the listing, the plugin has ten skills. Between them they cover mobile conversion rate optimization (CRO), product pages, checkout drop-off, coupon profitability, spin-to-win and exit-intent popups, embedded signup forms, and email marketing. Tunde can match his client's list against that one: the phone experience falls under mobile CRO, the checkout under checkout drop-off, the coupons under coupon profitability, and the mailing list under embedded signup forms and email marketing.